**Questions and answers on Claude's centralized management**

*Is centralized management still in beta?*
No. According to Anthropic's Claude changelog, it has left beta and reached general availability, and it supports more than one identity provider per company. The feature places a parent organization above an enrolled company's Claude Enterprise and eligible Claude Platform organizations.

*Does anything change for a company that chooses not to enroll?*
Yes, one thing does. Admins of individual organizations have lost the ability to create Compliance API keys that work across every organization, and that holds even when their company hasn't enrolled. Staying out of centralized management does not preserve the earlier permission.

*Can a HIPAA-ready organization take part?*
It can, on one condition. The organization's Primary Owner has to approve the enrollment.

*Which companies can use several identity providers?*
The answer depends on what sits under the parent organization. Support for more than one identity provider is generally available when the parent has a Claude Enterprise organization, and also when the parent has only Claude Console organizations.

*Is a Claude Enterprise organization required for multiple identity providers?*
It is not, because a parent made up only of Claude Console organizations is the second of the two setups that the changelog lists for this feature.